**Sticky routing: how long it holds**

Sticky routing in server-side fallback (Claude API, beta) sends a conversation's later requests to the fallback model that answered earlier. It lasts about 1 hour, and the clock starts from the latest request that the routing served, not from the first fallback. Even inside that hour it carries no guarantee, because the requested model can run again at any moment. Application code therefore has to cope with a reply from either model, and the response's top-level `model` field says which one wrote it.